# How to keep a host blocked across Claude Tag channels

With the Claude Tag API (beta, Claude Enterprise organizations only), a block entry in a Bundle refuses the requests that it matches. One such entry doesn't close a host for every channel. Say the Bundle on a Slack workspace blocks `api.example.com`. In an Anthropic-hosted environment, Agent Proxy looks at Bundles attached to the channel first, then the workspace, then your Slack defaults, then wider attachments such as the organization, and it stops at the first match. A channel-level Bundle that allows `api.example.com` therefore lets that channel through before the workspace block is reached.

To find every exception, audit four things:

1. **Allow entries in each Bundle.** Look for the exact host and for the wildcards `*` and `*.example.com`.
2. **Credentials in each Bundle.** A matching Bundle credential also ends the search at its level.
3. **Each channel's own Bundle.** Open it in claude.ai, since the API has no read access to it.
4. **Each channel's environment.** It governs some traffic that domain entries never see.

The last step matters because entries act only on requests that pass through Agent Proxy. In an environment that Anthropic hosts, pages that Claude opens with its fetch tool, plain HTTP requests and some package installs follow the environment's network access setting. To shut the fetch tool and plain HTTP out of `api.example.com`, pair the block entry with an environment that doesn't allow the host.

While reading entries, note any whose `read_only` field is `true`. Such an entry can have a priority that the API doesn't show, which changes its place in the order.